In a bike-share company's monorepo, a developer tucked the agent's skills under the billing service's folder, at `services/billing/.claude/skills`. She starts a Claude Managed Agents session against the GitHub repository and wonders why the agent shows no sign of having them.

Location is the first thing to check. When Managed Agents loads skills from a GitHub repository, it looks in the `.claude/skills` directory at the repository's root:

```
<repository root>/
  .claude/
    skills/
  services/
    billing/
```

Timing is the second. Discovery happens at session start, so after moving the directory to the root she should test with a fresh session created through `POST /v1/sessions`. That call is made on every run in any case, and it references the ID of the agent she already created.